**Q: Nobody on my team recognizes one certificate authority listed for our MCP tunnel in Claude Enterprise. Revoke it immediately, or is there a process?**

There is a process, and you follow it with an Owner. Use the procedure for revoking an unused certificate. It begins by ruling out the possibility that the entry is an old certificate authority (CA) that one of your installs still serves.

What comes next depends on that check. If the CA is still unexplained afterward, you must also follow the response to a compromised MCP tunnel. Revoking the CA doesn't excuse you from that step, which applies even if the Owner has already revoked it. Keep in mind that a setup token's holder can add a CA, and that revoking the token leaves such a CA in place.